**We have four linked organizations. Is there one Compliance API request that dumps the roles for all of them?**

List Compliance Roles works on one organization at a time, so make a request per organization UUID with a key that has `read:compliance_org_data`:

```bash
curl --fail-with-body -sS \
  "https://api.anthropic.com/v1/compliance/organizations/{org_uuid}/roles" \
  -H "x-api-key: $ANTHROPIC_COMPLIANCE_ACCESS_KEY" \
  -H "anthropic-version: 2026-10-21"
```

Replace `{org_uuid}` with each organization's `uuid`. The response carries a `data` array whose records include `id` (prefixed `rbac_role_`), `name`, `description`, `created_at` and `updated_at`. It is paginated, so pass `next_page` back as `page` while `has_more` is `true`. When you want a single role and know its ID, Get Compliance Role returns it under the same scope.